**Q: I'm several rounds into improving my Claude app against an eval. What's left is scattered: lots of different little failures, none big. Should I make a larger, more aggressive edit?**

Don't inflate the change. If no single failure behavior loses enough score to clear the noise floor (the variation between runs that comes from chance), treat the hill-climbing loop as stalled. The next step is to categorize the remaining failures.

Work on the measurement as well. More reps, meaning repeated runs of each case, or more cases are what lower the noise floor. If an agent is running the loop for someone, it should offer those options in that round's status message, since the eval set and budget don't change without the user's agreement.